A solutions engineer at an energy company has joined the monthly call where large organizations compare notes on running the Model Context Protocol (MCP) in production. He wants to know who runs it and who carries the group's conclusions to the people writing the specification.

The MCP Enterprise Interest Group (Enterprise IG) is led by two facilitators, each with a 6-month term. They are Raghu Chandra, listed as Independent (GitHub @raghu-chandra-mcp, Discord raghu.chandra), and Yannj_Fr of MCPApps Builders (GitHub @yannj-fr, Discord yannj_fr). All other listed members hold the level of Participant.

The facilitators are also the answer to his second question: they are responsible for packaging approved recommendations and delivering them to the relevant Working Group or Interest Group.